**Where's the admin panel for Claude Tag, and what role do I need?**

Go to `claude.ai/admin-settings/claude-tag`. That's where access and organization-wide behavior for Claude Tag are set, one scope at a time (a scope is a channel, a workspace, or the whole organization). Under **Claude's access**, the **Channels** tab gives each scope its own page, and the **Slack** page there is the one that covers your entire organization. As for roles, most of these controls require the Owner role. On the Enterprise plan, someone with the **Claude Tag Admin** permission can use most of them as well. If you're on another plan and aren't an Owner, expect to ask an Owner for most changes.